A paralegal at a kitchen-appliance maker inherits a shared folder of trademark certificates, patent grants and domain receipts, and nobody can tell her what comes due next. The portfolio skill in the ip-legal (IP Counsel) plugin of Anthropic's claude-for-legal GitHub repository is written for this job. It tracks registrations, renewals, maintenance fees and use declarations. She can use it to check what is renewing, to add or update an asset, to record a maintenance filing, or to audit the register for gaps, lapses and use-in-commerce questions. It also receives handoffs from prosecution and clearance work. The skill's reasoning is that cancelled trademark registrations, lapsed patents and lost domains are avoidable when the right deadline is on someone's calendar, tied to the right registration number, in the right jurisdiction.